The Anthropic TypeScript SDK comes from npm through `npm install @anthropic-ai/sdk`. Its default import, `Anthropic`, is instantiated with `new Anthropic()` to make a client for Claude Platform. A Messages API request is an awaited call to `client.messages.create`, given an object with `model`, `max_tokens` and `messages`. Here the model is Claude Opus 5.6, and `message.content` holds what it replied.

```typescript
import Anthropic from "@anthropic-ai/sdk";

const client = new Anthropic();
const message = await client.messages.create({
  model: "claude-opus-5-6",
  max_tokens: 1024,
  messages: [{ role: "user", content: "Hello, Claude" }]
});
console.log(message.content);
```